**How to Ask a Question and Print the Answer Once Your Go Tool Exists**

These steps pick up after a tool, here `weatherTool`, has been built for the beta tool runner in the Anthropic Go SDK. The runner handles the tool use loop between Claude and your functions. The variable `client` is your SDK client.

**1. Write the first user turn.** Use the Beta helpers and collect the turn in a `[]anthropic.BetaMessageParam`.

```go
messages := []anthropic.BetaMessageParam{
    anthropic.NewBetaUserMessage(anthropic.NewBetaTextBlock("Is it raining in Lisbon?")),
}
```

**2. Fill in both levels of the parameters.** `anthropic.BetaToolRunnerParams` nests the request (model, token limit, messages) inside `BetaMessageNewParams`. `MaxIterations` configures the runner, so it sits beside that field, at the top level.

```go
runnerParams := anthropic.BetaToolRunnerParams{
    BetaMessageNewParams: anthropic.BetaMessageNewParams{
        Model:     "claude-opus-5-6",
        MaxTokens: 16000,
        Messages:  messages,
    },
    MaxIterations: 5,
}
```

**3. Construct the runner.** The constructor lives under `client.Beta.Messages` and takes the tools first. It has one return value, so there is no error to check here.

```go
runner := client.Beta.Messages.NewToolRunner([]anthropic.BetaTool{weatherTool}, runnerParams)
```

**4. Run the loop.** `RunToCompletion` keeps going until Claude produces a final response, then returns a `*BetaMessage` and an error.

```go
message, err := runner.RunToCompletion(context.Background())
if err != nil {
    log.Fatal(err)
}
```

**5. Pick out the text.** `message.Content` is a `[]BetaContentBlockUnion`, a slice whose elements can be different kinds of block. A type switch on `AsAny()` reveals each one.

```go
for _, block := range message.Content {
    switch block := block.AsAny().(type) {
    case anthropic.BetaTextBlock:
        fmt.Println(block.Text)
    }
}
```

Write `anthropic.BetaTextBlock` in that case, with the `Beta` prefix. `TextBlock` is the non-beta type and does not belong here.